Lena is writing her first C++ bot for Zoom webinars at a conference company. When it drops out, she wants it to wait a little longer before each new attempt to get back in, and she wants that wait kept off the callback that reported the failure.

The example Meeting SDK bot in the Zoom plugin's Linux guide uses exponential backoff, meaning the delay doubles with each attempt, for example 2s, 4s, 8s. It schedules the rejoin on a detached `std::thread`:

```cpp
int delay_ms = config.reconnect_base_delay_ms 
               * (1 << (reconnectionAttempt - 1));

std::thread([this, delay_ms]() {
    std::this_thread::sleep_for(std::chrono::milliseconds(delay_ms));
    attemptRejoin();
}).detach();
```

The shift `1 << (reconnectionAttempt - 1)` gives multipliers of 1, 2, 4 and so on, applied to `config.reconnect_base_delay_ms`. The separate thread sleeps for that many milliseconds and then calls `attemptRejoin()`.